**Code review: an MCP tool that accepts an ID or a name**

A pull request adds a `find_resource` tool to a Model Context Protocol (MCP) server that follows the 2026-07-28 schema. Callers should supply either `id` or `name`. The submitted `inputSchema`, the JSON Schema for the tool's arguments, reads:

```json
"inputSchema": {
  "oneOf": [
    { "properties": { "id": { "type": "string" } }, "required": ["id"] },
    { "properties": { "name": { "type": "string" } }, "required": ["name"] }
  ]
}
```

**Comment 1: the root type is missing.** Arguments to an MCP tool are always a JSON object, so `inputSchema` must have `"type": "object"` at its root.

**Comment 2: `oneOf` itself is fine.** Next to the root type, any JSON Schema 2020-12 keyword is allowed. That covers composition (`oneOf`, `anyOf`, `allOf`, `not`), conditionals (`if`/`then`/`else`), references (`$ref`, `$defs`, `$anchor`) and the other standard validation or annotation keywords.

**Comment 3: move `properties` out of the branches.** A branch that fails because of a type error cannot be told apart from a branch that simply does not apply. Take the arguments `{ "id": 5, "name": "x" }`. The first branch fails on the numeric `id`, the second matches, `oneOf` is satisfied, and the string constraint on `id` is never enforced. Declare `properties` at the root and limit the branches to presence assertions such as `required`.

The requested revision:

```json
"inputSchema": {
  "type": "object",
  "properties": {
    "id": { "type": "string", "description": "Resource ID" },
    "name": { "type": "string", "description": "Resource name" }
  },
  "oneOf": [{ "required": ["id"] }, { "required": ["name"] }]
}
```

In this version the types are checked at the root whichever branch matches, and the branches decide only which argument is present.